Yuki is a cloud architect whose company buys all of its computing through Microsoft. A sister division runs on Google's cloud, and a third team uses Amazon's. She needs to know whether all three groups can get Anthropic's 5.6 models through their existing providers.

They can. Claude Opus 5.6 and Claude Sonnet 5.6 are both available on AWS, Google Cloud, and Microsoft Foundry. Yuki's own group would go through Microsoft Foundry, the sister division through Google Cloud, and the third team through AWS, and each has access to both models. Anthropic also offers the two models directly on the Claude Platform and, on paid plans, in the Claude apps and Claude Code.